**Q: Someone told me Zapia, the Claude-powered shopping assistant on WhatsApp, picked up a couple of million users in just one year. Is that accurate?**

Yes. Anthropic's customer case study reports that Zapia, BrainLogic's AI assistant for Latin American consumers, grew by 2.5 million users across Latin America in its first year while using Claude on Google Cloud. Two other results appear alongside that figure. Zapia generated over 90% positive user feedback, and it was handling hundreds of thousands of messages per hour. BrainLogic CTO Nicolás Loeff commented on the reception: "Users like the quick responses from Zapia. In general, sentiment has been very positive."